# Practice exercises: schemas and strict tools on Claude Platform

These exercises cover structured outputs, the feature that makes Claude's reply match a JSON schema supplied in the request. Code is for the Anthropic Python SDK.

**Exercise 1.** An invoice can contain any number of purchases, each with a description, a quantity and a unit price. Write Pydantic classes for the schema, including the invoice number, date, customer name and total.

*Solution.* Define the purchase as its own `BaseModel`, then refer to it as a list inside the invoice class:

```python
from pydantic import BaseModel


class LineItem(BaseModel):
    description: str
    quantity: float
    unit_price: float


class Invoice(BaseModel):
    invoice_number: str
    date: str
    total_amount: float
    line_items: list[LineItem]
    customer_name: str
```

Here `date` and `invoice_number` are plain strings, and the numeric values are floats.

**Exercise 2.** A teammate uses no output schema but marks a tool with `strict: true`, which is called strict tool use. What happens to the request's data under zero data retention (ZDR)?

*Solution.* Strict tool use shares a grammar pipeline with structured outputs and has the same qualified ZDR terms. Prompts and Claude's outputs are not stored. The JSON schema alone is cached, for at most 24 hours after it was last used. Restrictions apply to Covered Models.

**Exercise 3.** The `Invoice` schema above will be sent to an Opus 5.x model or to a Mythos model. Name the supported IDs.

*Solution.* For Opus 5.x, structured outputs work with `claude-opus-5-6`, `claude-opus-5-5` and `claude-opus-5`. For Mythos, the options are `claude-mythos-preview`, `claude-mythos-5`, `claude-mythos-5-1` and `claude-mythos-5-2`.